**Runbook: a new workspace with a customer-managed encryption key on AWS or Google Cloud**

Use this procedure to create a Claude workspace and attach a customer-managed encryption key (CMEK). Follow the branch for your platform. An Admin API key (`sk-ant-admin...`) works in neither branch.

**Branch A: Claude Platform on AWS**

1. Load your AWS credentials. Calls travel through Amazon's gateway and are signed with them, and an OAuth token is not an alternative.
2. Create the workspace. The workspace endpoints work on this platform.
3. Register the key through the CMEK external-key endpoints, or do it in the Claude Console.
4. Attach the key to the workspace, again by API or in the Console.
5. Treat step 4 as the validation. This platform has no external-key validate endpoint, and the key is validated at the moment of attachment. A script that has a separate validate call between steps 3 and 4 should drop it.

**Branch B: Claude Models on Google Cloud (Anthropic managed)**

1. Open the Claude Console. Most Admin API endpoints are not offered on this platform, so the work is done in the Console instead of in a script.
2. Create the workspace in the Console.
3. Register the key there.
4. Verify the key there.
5. Attach it to the workspace there.

Google Cloud credentials come into play for a different job, calling the usage and cost endpoints.

When scheduling, remember that Branch A can run by API from start to finish, while Branch B needs someone working in the Console.